**Q: Am I right that the Zoom plugin's `debug-zoom` skill only handles login and token problems? My webhooks are the thing that's broken.**

No, its scope is wider than authentication, and webhooks are covered. The `debug-zoom` skill, part of the partner-built Zoom plugin for Claude in anthropics/knowledge-work-plugins, is meant for cases where any of five kinds of Zoom behavior is failing: auth, API, webhook, SDK, or MCP (the Model Context Protocol, used by the plugin's bundled Zoom connectors). Its description also says what you should need from it: "a ranked hypothesis list plus verification steps." In other words, it suits a situation like yours, where a webhook flow is failing and you want likely causes put in order along with a way to check them.